**If our developers use Claude Code through the Claude apps gateway, can the company read their prompts?**

That depends on which telemetry your organization turns on. The Claude apps gateway, the self-hosted service that sits between Claude Code clients and your model provider, doesn't log or store prompt or completion content itself. What your organization's telemetry collector receives as usage data is the developer's identity, token counts, and the model used.

Your organization can also collect richer telemetry, such as logs and traces, and it makes that choice separately for each destination. Those signals can include prompts, responses, commands, and file paths. A destination that gets only usage telemetry sees who used which model and how many tokens, while one opted in to logs or traces may see content.